A controller at a consulting firm sees one lump figure per day for Claude and wants to know how much of it comes from web searches, how much from running code and how much from tokens. The legacy Claude Enterprise cost report, `GET /v1/organizations/analytics/cost_report`, separates these components when the request groups by `cost_type`:

```bash
curl -G https://api.anthropic.com/v1/organizations/analytics/cost_report \
    -H "Authorization: Bearer $ANTHROPIC_API_KEY" \
    -d 'starting_at=2026-09-01T00:00:00Z' \
    -d 'group_by[]=cost_type'
```

Each row's `cost_type` is then `code_execution`, `tokens` or `web_search`. Without that grouping, `cost_type` is null and `amount` is the combined total, which is the lump figure the controller was seeing. The call works for organizations on a Claude Enterprise plan, using an API key with the `read:analytics` scope. For an integration being built new, `GET /v1/organizations/analytics/cost` is the recommended endpoint.